**Retrying Create Bundle Credential and Create Bundle Domain**

Create Bundle Credential and Create Bundle Domain are beta Claude Tag API endpoints that add a credential, or a rule that allows or blocks requests, to a Bundle.

```
POST /v1/organizations/claude_tag/bundles/{bundle_id}/credentials
POST /v1/organizations/claude_tag/bundles/{bundle_id}/domains
```

Either request can be sent again after a timeout or a 5xx error. If the credential or Bundle Domain was already stored, the repeated request returns 409.